The `anthropic-version` HTTP header selects the Claude API version for integrations that call the API without an SDK. Setting it to `2026-10-21` puts the request on that API version. This cURL call sends a Messages API request to `claude-opus-5-6` with the header in place:

```bash
curl https://api.anthropic.com/v1/messages \
  -H "x-api-key: $ANTHROPIC_API_KEY" \
  -H "anthropic-version: 2026-10-21" \
  -H "content-type: application/json" \
  -d '{
    "model": "claude-opus-5-6",
    "max_tokens": 1024,
    "messages": [{"role": "user", "content": "Hello, Claude"}]
  }'
```